A retired geography teacher named Odile uses Claude Free to plan walking trips. Some months ago she agreed to let her conversations contribute to making Claude better. She has since changed her mind and assumes the earlier choice is permanent.

It is not. People who use the Claude.ai consumer products, such as Claude Free, Pro and Max, can always update their privacy settings to change whether Anthropic may use their data to improve Claude. Odile opens Settings, selects Privacy, and switches off "Help Improve Claude". She can switch it on again later.

Switching it off has limits. Data already included in training that has started, or in models already trained, stays there. Conversations flagged by Anthropic's safety classifiers may still be used to improve internal trust and safety models, detect harmful content, enforce policies, or advance safety research.